Before launching a podcast show-notes generator written in C#, its author asks whether to write a wrapper that repeats a Claude call after a dropped connection or a "too many requests" reply.

For those failures, the Anthropic C# SDK does the repeating itself. With default settings, it retries certain errors up to two times, so one call can make three attempts in all. The errors that qualify are:

- connection errors and timeouts
- 408 Request Timeout
- 409 Conflict
- 429 Too Many Requests
- 5xx server errors

No setup is needed. A client created with `AnthropicClient client = new();` behaves this way on a call such as `await client.Messages.Create(parameters)`, where `parameters` is a `MessageCreateParams`. The author can drop the wrapper for these cases and should still handle the exception that arrives when all three attempts fail. The `MaxRetries` property changes the count.